# Worked example: one web app, a local session and an SSH session

Priya builds a dashboard in Claude Desktop's Code tab, first on her laptop and later on a remote machine.

**On the laptop.** Claude generated an initial preview server configuration from the project, but her app starts with a custom dev command. She edits `.claude/launch.json` to match. Claude starts the server, and since the Browser pane (the Code tab's built-in browser) isn't showing, she clicks **Open** on the server's card in the chat. She clicks around the app herself, then watches Claude check its change by taking screenshots, inspecting the DOM, clicking elements, and filling a form, fixing an issue it finds. When finished, she stops all servers at once from **Dev servers** in the pane's header.

**Over SSH.** The same routine fails. Claude has no Browser pane tools in an SSH session, so it can't open the app in the pane or auto-verify changes. The **Dev servers** menu and her configured preview servers aren't available. Priya starts the server on the remote machine and forwards its port to her laptop to look at the app.

**An HTML report.** Claude then links an HTML file, which previews in the pane with one empty chart under the notice `Parts may be missing here`. The notice doesn't mention scripts, which means that the file's own scripts ran; the chart is empty because it loads its library from the web. This notice has an **Export** button, so she selects it and opens the saved file in her browser, where content from the web loads. WSL previews follow the same rule.